About an hour after her Zoom integration starts, Leila's calls begin to fail. She is a junior developer at a tutoring company, and she wonders whether switching to a different sign-in method would give her credentials that last longer.

It would not change this particular number. The OAuth flows guide in the Zoom plugin for Claude, part of Anthropic's knowledge-work-plugins repository, lists an access token lifetime of 1 hour for all four Zoom OAuth flows: Server-to-Server (S2S) OAuth, User OAuth, Device Flow and the Chatbot flow. The access token is the Bearer token that the app sends with its API requests.

The flows differ in what happens after that hour. S2S OAuth and the Chatbot flow have no refresh token, so the app requests a new token. User OAuth and Device Flow come with refresh tokens that commonly last about 90 days.